**Resuming from the terminal tab that was already in the side folder**

Oliver, a student building a web app, left a terminal open inside `.claude/worktrees/feature-auth`. He starts Claude Code there, resumes his session interactively, and sees `Could not re-enter your worktree <path>`.

That directory is a git worktree, a separate checkout with its own branch. The message means Claude Code couldn't vouch for the worktree from the place where it was launched, and the most common reason is exactly what Oliver did: launching from inside the worktree. The binding that ties his session to the worktree is kept.

The remainder of the message names the fix. If it says `launch from the parent checkout` or `Run the resume from the project checkout`, Oliver changes to his main checkout and resumes from there, with no need to recreate the worktree. A different ending has its own remedy, so he follows the wording he actually sees.